**MongoDB Atlas as the issuer of Voyage AI credentials**

MongoDB Atlas generates the model API key that unlocks Voyage AI models, the embedding and reranking models covered in Claude Platform's embeddings guide. An Atlas account is a prerequisite, so the process opens with signing up or logging in. The rest happens inside an Atlas project:

1. Select **AI Model APIs** in the navigation bar.
2. Click **Create model API key**.
3. Give the key a name.
4. Click **Create**.

The resulting key can then be stored in the `VOYAGE_API_KEY` environment variable for convenience.